The prefix check of preserved thinking, which tests returned thinking blocks against the conversation that produced them on Claude models such as Claude Fable 5.1, fails in three situations besides a plain client-written summary. The first is turns kept by pausing after compaction at a token threshold. The second is turns Claude produced while the developer's own code was summarizing in the background. The third is turns that remain after a cut of the history. In each case the thinking in those turns doesn't pass.